**The model and the feature: two checks under Legacy ZDR**

Whether a Claude API request stays inside a legacy zero data retention (Legacy ZDR) arrangement depends on the model it calls and on the features it uses.

*The model.* Covered Models require 30-day retention unless the organization qualifies to use them with zero data retention. Claude Opus 5.6 is one, and some organizations with Legacy ZDR aren't eligible to use it under that arrangement. Eligibility, once confirmed, might still not extend to requests made under the Cyber Verification Program. Requests that use Enterprise Frontier Safeguards (EFS) and apps that use App Attest are outside these Legacy ZDR eligibility rules for Claude Opus 5.6.

*The feature.* Anthropic's feature eligibility tables give each feature one of three values.

| Value | Meaning under Legacy ZDR |
| :-- | :-- |
| Yes | The feature is fully eligible. With a Covered Model, this is true only if the organization qualifies to use that model under Legacy ZDR. |
| Yes (qualified) | Prompts and outputs aren't stored. A bounded technical artifact, identified in the Details column, is kept briefly so the feature works. |
| No | The feature isn't eligible. |

The two checks fail differently. On the Claude API, a retention configuration that doesn't meet the requirement for Claude Opus 5.6 produces a 400 `invalid_request_error`. A feature marked "No" can't be expected to produce any error. Its data simply falls outside the arrangement and follows the retention policy documented for that feature. The Files API (`/v1/files`) is an example: it is marked "No", and files remain until they are explicitly deleted or reach their configured expiration.

This handling of "No" features applies equally under EFS ZDR, which is in beta, and it holds unless a feature's Details entry says otherwise.